A platform engineer at a retail chain is writing a cleanup job. His idea is to compare the company's Claude add-ons against what his deployment pipeline published and remove everything else.

The Claude API's Delete Plugin endpoint can do the removal:

```
DELETE /v1/organizations/plugins/{plugin_id}
```

It permanently deletes a Plugin along with every version it holds, with the same effect as an administrator deleting it in claude.ai. It works on a Plugin that belongs to the organization or to a member, even a member who has since left.

His selection rule is the problem. Anthropic's documentation warns against deleting a Plugin only because your pipeline did not create it, since a member or an administrator might have added it in claude.ai. The job needs a better reason for each deletion.